Three people on a retailer's marketing team each want numbers written up: one wants results for a holiday promotion, one wants to know how the newsletter is doing, and the head of marketing wants everything summarized for the month.

The `performance-report` skill in Anthropic's Marketing plugin (knowledge-work-plugins repository) has Claude determine which of five report types is needed:

- **Campaign report**: performance of a specific campaign.
- **Channel report**: one channel, such as email, social, paid or SEO.
- **Content performance**: how content pieces are performing.
- **Overall marketing report**: a cross-channel summary, weekly, monthly or quarterly.
- **Custom**: a scope the user defines.

The holiday promotion calls for a campaign report, the newsletter for an email channel report, and the monthly roll-up for an overall marketing report. A request that fits none of the first four goes under custom.